# Decision guide: which Claude Docs shortcut fits the content?

Claude Docs has text shortcuts for formatting words, block shortcuts for the kind of block a line is, and typed characters for inserting things. Windows keys are in parentheses after the Mac keys.

**Code.** Format a file name or variable within a sentence with Cmd+E (Ctrl+E), the code text style. For a standalone snippet, make a code block with Cmd+Option+C (Ctrl+Alt+C).

**Emphasis or quotation.** Words can be bold (Cmd+B), italic (Cmd+I), underlined (Cmd+U), or struck through (Cmd+Shift+S or Cmd+Shift+X), with Ctrl in place of Cmd on Windows. Adding Shift to the bold shortcut gives a different result: Cmd+Shift+B (Ctrl+Shift+B) makes a quote block.

**A section title.** Choose a heading level with Cmd+Option+1 through Cmd+Option+6 (Ctrl+Alt+1 through Ctrl+Alt+6). Cmd+Option+0 (Ctrl+Alt+0) sets normal text.

**A series of items.**

| Content | Block | Mac | Windows |
| --- | --- | --- | --- |
| Ordered steps | Numbered list | Cmd+Shift+7 | Ctrl+Shift+7 |
| Unordered points | Bulleted list | Cmd+Shift+8 | Ctrl+Shift+8 |
| Tasks | Checklist | Cmd+Shift+9 | Ctrl+Shift+9 |

On a checklist line, Cmd+Return (Ctrl+Enter) checks or unchecks the item.

**A reference.** Cmd+K (Ctrl+K) makes a link. To point at a person, a date, another doc, or a doc tab (one of a doc's own tabs), type @ for a mention. Option+Return (Alt+Enter) opens a link, and it opens a mentioned doc or doc tab when the mention is selected.

**Something new.** Type / to insert a block such as a table, code block, checklist, or date. Type : to add an emoji by name.